Marisa runs operations at an architecture firm, and every month a few designers burn through far more Claude usage than the rest. She wants a ceiling on what each person can spend, a way to see why someone has the ceiling they have, and a place to handle the people who ask for more.

The Claude Enterprise Admin API covers all three. Its spend limits cap each member's usage credit spending over a recurring period and show where each limit is inherited from. It also lets her review and act on members' requests for a higher limit.

The API is in public beta and is available only to organizations on a Claude Enterprise plan with usage credits enabled. If her firm hasn't enabled usage credits, the Primary Owner can turn them on under Billing settings in Claude.